Two profiles share one name in the admin panel of a board-game collection tracker. The collector made the first by logging in with Claude on the website and the second while adding the tracker's connector in Claude. The developer had registered one OAuth app for the site and another for the connector.

That split explains the duplicate. Each OAuth app in the Claude Console gives the same person a different identifier, called `sub`, so two apps can lead to two accounts. One app should serve both the product and the connector. Because this product already supports signing in with Claude, the developer opens the website's app and prepares it for the connector too.

Signing in with Claude is a Beta Service. Its endpoints, parameters and behavior can change, and it might not be suitable for production use.